The reg-gap-analysis skill of Anthropic's ai-governance-legal plugin (anthropics/claude-for-legal) defines the first two items Claude researches for each AI regulatory regime. Scope means who is covered: provider/builder, deployer, distributor or user, along with any sectoral carve-outs. Applicability thresholds are the measures that can determine whether the regime reaches a company, and the skill lists revenue, user count, headcount, compute, model category and affected-population size.